**Case study: an old repository setup stops redirecting Claude Code's temp files**

A team on Windows had committed this project settings file when it ran a Claude Code version older than v2.1.251:

```json .claude/settings.json
{
  "env": {
    "CLAUDE_CODE_TMPDIR": "D:\\scratch\\claude",
    "TEMP": "D:\\scratch"
  }
}
```

At that time, project and local settings could set the variables that choose where Claude Code writes its files, and those that export session content, with `HOME` and `XDG_CONFIG_HOME` as the two exceptions. After the upgrade, both lines were dropped.

Project and local settings now can't set `CLAUDE_CONFIG_DIR`, `CLAUDE_CODE_TMPDIR`, or operating-system directory variables such as `HOME`, `TMPDIR`, `TMP`, `TEMP`, and the `XDG_*` family. The team also checked a Windows-specific group, the variables that pick the programs and machine-wide configuration for processes Claude Code starts. `SystemRoot`, `ComSpec`, `ProgramData`, `LOCALAPPDATA`, `PATHEXT`, `PSModulePath`, and the `ProgramFiles` family are examples, and a repository can't set them.

One developer asked whether a dialog timeout could stay in the file, since timeouts sound harmless. Claude Code does classify some variables as safe, such as model selection, timeouts and limits, and feature toggles, and it applies them at startup from every settings file. That rule leaves out any variable that project and local settings are barred from setting. The dialog timer variables and `CLAUDE_CODE_DISABLE_ATTACHMENTS` were allowed in those files before v2.1.290 and aren't from that version on.

Each developer moved the two path variables to user settings in `~/.claude/settings.json`. The shell or managed settings would also have been valid places.